**Feature lookup steps in zoom-meeting-sdk-windows**

The zoom-meeting-sdk-windows skill, in the partner-built Zoom plugin of Anthropic's knowledge-work-plugins repository, gives a procedure for implementing a specific Zoom Windows Meeting SDK feature. After reading the skill's SDK Architecture Pattern document, the developer finds the feature's controller in the first path below and its header in the second:

```
SDK/x64/h/meeting_service_interface.h
SDK/x64/h/meeting_service_components/
```

The last step is to follow the skill's universal pattern: Get controller → Implement listener → Use methods.